Rosa builds an internal operations agent for a logistics company. Each time the agent runs, it needs login credentials for a few of the company's systems, and so far she has been pasting those secrets into her setup script by hand. She wants a dedicated place in the platform where such credentials live so that her agents can use them while they work.

The Claude API's Managed Agents beta has a resource meant for this job: the vault. A vault, represented in the API as a `BetaManagedAgentsVault` object, stores credentials for use by agents during sessions. Rosa's first step is to create one by sending `POST /v1/vaults` with a `display_name`, including the beta header `anthropic-beta: managed-agents-2026-04-01`. The response is the vault object itself, with an `id` that begins with `vlt_`.